Angel Wang, Partnerships Lead at the patent AI company Solve Intelligence, named two qualities of Claude in Anthropic's case study. Wang said that Claude "has consistently performed well across multiple tasks, particularly on long-context, reasoning-heavy requirements." Wang also said that it tends to be appropriately measured rather than overconfident or making promises it cannot substantiate, and called this important when building trust in high-stakes patent work.